A run of capitals in a Java class name is not split letter by letter in the tool name Claude sees. Take a tool class `ReadXMLFile` registered through the Anthropic Java SDK. The `X` comes after a lowercase letter and gains an underscore. The `M` and `L` gain none. The `F` sits between an uppercase and a lowercase letter and gains one, giving `read_xml_file`. The same two rules yield `my_json_parser` from `MyJSONParser` and `parse_json` from `ParseJSON`. They are part of the SDK's tool name conversion from camel case to snake case.